**Exercise set: parsing `ant` commands**

The Anthropic CLI, `ant`, turns Claude API resources into shell subcommands built on the pattern `ant <resource>[:<subresource>] <action> [flags]`. Try each exercise before reading its answer.

**1. Split `ant models list` into parts.**

*Answer:* The resource is `models` and the action is `list`. There is no subresource, and no flags are given.

**2. Split this command:**

```sh
ant beta:sessions:events list --session-id session_01...
```

*Answer:* `beta:` marks sessions as a beta resource, `events` is the subresource joined with a colon, `list` is the action after the space, and `--session-id` is a flag.

**3. A colleague writes `ant agents retrieve --agent-id agent_01...` and adds an `anthropic-beta` header by hand. Correct it.**

*Answer:* Agents live under the beta prefix, and the CLI supplies the header itself:

```sh
ant beta:agents retrieve --agent-id agent_01...
```

**4. Which commands work with the queue of a self-hosted Managed Agents environment?**

*Answer:* `ant beta:worker poll` and `ant beta:worker run`, along with `ant beta:environments:work stats` and `ant beta:environments:work stop`. Between them they drive the work queue and monitor it. In the second pair, `work` is a subresource of environments.

**5. You have forgotten a resource name, and then the flags of one action. What do you type?**

*Answer:* The top-level help gives the resource list, and help on the subcommand gives its flags:

```sh
ant --help
ant beta:agents retrieve --help
```